After a trade show, an equipment salesman finds a name scribbled in his notebook with no business card to go with it. He remembers a promising conversation and wants to phone the person this week.

The Lusha plugin for Claude includes a component called `enrich-contact` for this case. According to Lusha's listing in the Claude marketplace, it looks up a person and returns their verified phone numbers, email and company context. The listing says it is meant for requests worded like "look up [name]", "get me the contact info for [person]" or "find [name]'s phone number". With Lusha connected to Claude, the salesman would type one of those phrasings and put the name from his notebook in place of the bracket. The lookup covers a way to call, a way to write, and background on the person's company.